A PHP storefront plugin and a C# desktop companion make up a customer-reply tool for florists. Both call Claude on Amazon Bedrock (`bedrock-runtime`), and the developer needs to know which client lets a request name the florist it serves.

The SDK client for `bedrock-runtime` does this. It ships in the same SDK package for Amazon Bedrock as the `bedrock-mantle` client, and its latest version takes a user profile ID (the value attributing a request to an end customer) the same way. It is called `AnthropicBedrock`, with these names in other languages:

- PHP: `Bedrock\Client`
- C#: `AnthropicBedrockClient`
- Go: `bedrock.WithLoadDefaultConfig()`
- Java: `BedrockBackend`
- Ruby: `Anthropic::BedrockClient`
- Rust: `bedrock::Client`

An earlier version leaves requests unattributed unless the developer adds the ID. Some models need an earlier SDK version, so that should be checked before upgrading.